A research editor preparing a report for layout faces a grid of 35 dollar figures and wants readers to spot the strong and weak corners quickly. For this grid, which shows price per share against WACC (weighted average cost of capital) and the terminal growth rate, the initiating-coverage skill's Task 3 workflow in Anthropic's financial-services repository gives Claude a formatting instruction:

```
Format as heatmap: Green (high values) → Yellow → Red (low values)
```

In the workflow's illustrative table, price rises as WACC falls and as terminal growth rises. The highest cell, $68, sits at 9.0% WACC and 3.5% growth, so that corner is the green end. The lowest, $36, sits at 12.0% WACC and 1.5% growth, the red end. The base case of 10.8% and 2.5% is noted as $46.